A rubric, in the commerce-evals skill of the commerce-builder plugin (anthropics/commerce-agents), consists of one PASS condition and one FAIL condition such that no response satisfies both.

```json
"rubric": "PASS if <condition>. FAIL if <condition>."
```

It names the fixture fact that decides the outcome, for example the updated delivery date or the price today. Any variants the author accepts are written into it. Tone, length, and the order in which components appear are left out of it entirely.